An investigational pharmacist is asked to send the protocol team basic product facts about a study medicine and would like a checklist. The drug and biologic version of Section 6.1 in the clinical-trial-protocol skill, found in the anthropics/healthcare repository, provides one. Identification consists of the generic name, the trade name if applicable, and the manufacturer's name and location. Regulatory status takes one of two forms. If the drug is FDA approved, the protocol lists approved indications and the approval date. If it is investigational, the wording is "Investigational drug, IND number [if known], IND application [submitted/approved]". Formulation details follow: dosage form (such as tablet, capsule, injection or infusion), available strengths, active ingredients with chemical name and quantity per unit, excipients (the inactive ingredients), appearance, and packaging, meaning how the product is supplied.